The `aws-external-anthropic` namespace holds the IAM actions of Claude Platform on AWS, one mapped to every API route. AWS IAM (Identity and Access Management) policies allow or deny those actions, and that decides which calls a principal may make. For instance, `POST /v1/messages` maps to `CreateInference` and `GET /v1/models` maps to `ListModels`. Managed policies cover common access patterns; they include `AnthropicReadOnlyAccess`, `AnthropicInferenceAccess`, `AnthropicLimitedAccess` and `AnthropicSelfHostedEnvironmentAccess`.